**What does Claude's code execution tool cost?**

The price depends on how you use it. The code execution tool, which lets Claude run code in a sandboxed container through the Claude API, is free when used with the web search or web fetch tools.

Otherwise, each organization gets 1,550 free hours per month, and time beyond that costs $0.05 per hour. The allowance is counted per organization. As a worked example, an organization that uses 2,000 hours in a month without web search or web fetch has 450 hours over the allowance, which comes to $22.50. An organization that uses 1,000 such hours stays inside the free allowance.